`webinar:write:sip_dialing` is the granular OAuth scope for the Zoom endpoint "Get a webinar SIP URI with passcode", per the scopes reference in the Zoom plugin of Anthropic's knowledge-work-plugins repository. Although the endpoint's name begins with "Get", the scope's action is `write` and not `read`. The entry also includes `webinar:write:sip_dialing:admin`, and it lists no `:master` variant.